**What happens after a reply stops at 32,000 output tokens in Claude Code**

When Claude Code is running a model it does not recognize and a lengthy answer is cut at 32,000 output tokens, the reply carries on under a higher limit of 128,000. This continuation for unrecognized models was one of the improvements shipped on November 17, 2026, in version 2.1.327 of Claude Code.